**Mapping API routes to retention rules**

*I keep a spreadsheet of every Claude API route we call. Which rows get the Managed Agents label, and what should the label say?*

Tag three rows:

- `/v1/agents`
- `/v1/sessions`
- `/v1/environments`

These are the applicable endpoints for the data handling rules of Claude Managed Agents, a beta feature. In the HIPAA column, write "not eligible." In the column for zero data retention (ZDR), write "not eligible" too, and add a footnote for the single exception: self-hosted Managed Agents under Legacy ZDR. That footnote belongs to the ZDR column only, since HIPAA has no listed exception for any Managed Agents sub-feature.